After watching Anthropic's Cowork demo from February 24, 2026, an in-house lawyer has two questions. The legal team on screen seemed to be working in a different product from everyone else, and she could not place the company being shown.

The company, Silvern Capital, is fictional. Most of its teams in the demo work in Cowork, but the legal team works in Thomson Reuters CoCounsel Legal. Anthropic describes CoCounsel Legal as "a purpose-built legal agent, reimagined from the ground up using the Claude Agent SDK." What she noticed was therefore a Thomson Reuters product and not a view inside Cowork. The Claude Agent SDK came up again in the same announcement, where Anthropic said that plugins work across Cowork and anything built on the Claude Agent SDK.